**New to Compose here. Can I just `export` the gateway URL and key in my terminal before starting self-hosted Claude Managed Agents?**

Put them in `.env` instead. On a Docker Compose install that reaches a model gateway under the default provider, `ANTHROPIC_BASE_URL`, `ANTHROPIC_API_KEY` and `ANTHROPIC_AUTH_TOKEN` are set in that file, not in your shell.

Values in your shell override the ones in `.env`, so a leftover export would win. Guard against that by unsetting all three in front of every `docker compose` command:

```bash
env -u ANTHROPIC_BASE_URL -u ANTHROPIC_API_KEY -u ANTHROPIC_AUTH_TOKEN docker compose up -d
```

After editing `.env`, use `docker compose up -d` as shown rather than a restart, because a restart doesn't reread the file.